# Decision guide: adapting the Agent Proxy Deployment to your cluster

Claude Code's self-hosted Agent Proxy, which self-hosted runners and their sessions use to reach Anthropic, has an example Kubernetes Deployment with these starting values: `replicas: 1`, strategy `Recreate`, a 30-second `terminationGracePeriodSeconds`, an image referenced by `sha256` digest, and scheduling onto a proxy-only node pool through a `nodeSelector` and a `NoSchedule` toleration. Four decisions come up before and after you apply it.

**One replica or several?**

| Setting | One replica | Several replicas |
|---|---|---|
| `replicas` | `1` | raise it |
| `strategy` type | `Recreate` | `RollingUpdate` |
| `publishNotReadyAddresses` on the Service | `true` | remove it |

Several replicas can share one Agent Proxy key. Give them the same interception CA, listener certificate, proxy settings, secrets file and request hook.

**Which probe gets `/readyz`?** Readiness. Do not use it for liveness. The example defines it this way:

```yaml
readinessProbe:
  httpGet:
    path: /readyz
    port: 8081
  timeoutSeconds: 5
```

**Is 30 seconds enough grace time?** That depends on whether the proxy is configured with a request hook. If it is, add 15 seconds to the hook's timeout. When the sum exceeds 30, use the sum as `terminationGracePeriodSeconds`. A 10-second timeout gives 25, so 30 stays. A 40-second timeout gives 55, so the field becomes 55.

**When can the old image go?** During an update, hold on to the previous digest and the image it points to until a session works through the new pod. Those two things are what let you roll back.